A member at a recipe-planning app sees a warning about an unloaded comment on a control where he is sure nobody ever wrote one. Scrolling through the Security posture page in claude.ai, he finds the same warning everywhere and suspects that his permissions are too low.

The message "This attestation may have a comment that couldn't be loaded." appears on every attestation, with or without a comment. Seeing it on a given attestation therefore does not show that a comment is saved there. The message also does not depend on role, and an Owner might get it too, so asking for a higher role is not the remedy.

He should reload the page and try again. If the message stays after the reload, he contacts the Anthropic account team. He should not clear any attestation, because clearing permanently deletes any comment on it.